A touring stage manager steps off a train in a town she doesn't know. Before the afternoon is over she has to message the crew, put a rehearsal in the calendar and work out an evening plan nearby, and her laptop is packed away.

The Claude app on mobile covers all three jobs. Anthropic wrote on November 20, 2025 that on mobile Claude can draft messages, create calendar invites, or make plans using the user's location. Its stated reason was that a thinking partner "isn't useful if it's stuck in one place." From her phone, she can ask Claude to draft the note to the crew, to create the rehearsal invite, and to make a plan for the evening using her location.